**Q: Okay, I've cleaned up my RNA and my ATAC data separately. How do I put them back together so that MultiVI can use them?**

Match the cells again first, then build one MuData object. The MultiVI workflow in the scvi-tools skill of Anthropic's bio-research plugin takes the intersection of the cell names (`obs_names`) in the two preprocessed AnnData objects, subsets both to those common cells, and passes them to `md.MuData` under the keys `"rna"` and `"atac"`. Here `md` is the `mudata` package. Printing the cell count and feature counts afterwards shows what the combined object contains.

```python
common_cells = adata_rna.obs_names.intersection(adata_atac.obs_names)
adata_rna = adata_rna[common_cells].copy()
adata_atac = adata_atac[common_cells].copy()

mdata = md.MuData({
    "rna": adata_rna,
    "atac": adata_atac
})

print(f"Combined multiome: {mdata.n_obs} cells")
print(f"RNA features: {mdata.mod['rna'].n_vars}")
print(f"ATAC features: {mdata.mod['atac'].n_vars}")
```